**Upgrading from Claude Fable 5.1 to Fable 5.2 can't cost us keep-tail compaction anywhere, can it?**

On plain Amazon Bedrock it would. Keep-tail compaction, the Messages API beta (`compact-2026-09-04`) that summarizes older turns and resends recent ones word for word, lists Claude Fable 5.1 and Claude Fable 5 on Amazon Bedrock but not Claude Fable 5.2.

All three Fable versions are listed on the Claude API, Amazon Bedrock (bedrock-runtime), Claude Platform on AWS, Claude Models on Google Cloud (Google managed) and Microsoft Foundry (hosted on Anthropic), so the upgrade keeps the feature there. Microsoft Foundry (hosted on Azure) lists no Fable model for it at all. On bedrock-runtime, access is through the InvokeModel API, with the beta in the request body.